**Q: Explore subagent in Claude Code: what is it, and since when?**

Explore is a subagent that searches through your codebase. Anthropic introduced it in Claude Code 2.0.17, and the changelog entry for that version reads: "Introducing the Explore subagent. Powered by Haiku it'll search through your codebase efficiently to save context!" Its stated purpose, then, is to save context by handling codebase searches efficiently, and at its introduction it was powered by Haiku. Explore shipped in the same release that added Haiku 4.5 to the model selector. It is a different subagent from Plan, which arrived later, in Claude Code 2.0.28, for plan mode.